`desktopMcpServersListScope`, a managed setting for Claude Desktop v6.28899.2 or later, has two values that cover only local Code tab sessions. With `"code"`, the app checks the MCP servers that users add against both managed lists, the `allowedMcpServers` allowlist and the `deniedMcpServers` denylist. With `"off"`, it checks those servers against the denylist alone. Depending on where it is set, `"off"` can be read as `"all"`, so its placement matters.

```json
{ "desktopMcpServersListScope": "code" }
```